Whatever permissions the launching process holds, the shell commands hold too when a developer runs Anthropic's orchestration mode example (Claude API, Python SDK, `claude-opus-5-6`). This includes commands requested by its parallel subagents. The example applies a timeout, truncates output and unsets API credentials, but it does not isolate execution. The reason is that its local implementation of the Anthropic-defined `bash_20250124` tool, the `run_bash` function, is unsandboxed example code.